**Who can link, and who stays linked: a stage-by-stage table**

Two questions recur over the life of a Linked billing app (Claude Platform OAuth, beta): who may create a new connection between an organization and the app, and what becomes of existing connections. Test users are the people named on the app's **Test users** list in the Claude Console. The table assumes an organization without invoiced billing, whose app goes through Anthropic's review.

| Stage | New connections | Existing connections |
| --- | --- | --- |
| First submission **In review** | Test users only | Test users stay connected |
| First submission **Not approved** | Test users only | Test users stay connected |
| Approved (**Active**) | Any eligible customer | Test users stay connected |
| Live app, change awaiting approval | Test users only | Linked customers stay linked |

In the first two rows the list remains editable, so testers can be added or removed. A **Not approved** result has one further effect: the developer can't publish the app again unaided.

Approval makes the app live. The OAuth apps page marks it **Active**, **Who can link** changes to **Any Claude user**, and the Console hides the **Test users** list.

The last row needs the most care. Requests billed to already-linked customers keep working while a change to the name, logo, homepage or redirect URIs is pending. A customer who unlinks, however, can come back only through a person on the **Test users** list, and any cap change obeys the rules for caps while testing.

Results appear on the app's page. Anthropic usually also sends an email, addressed to the person who published the app or, for a live app's change, to the person who saved it.